A file deletion may need approval while other tools start immediately. In the Anthropic TypeScript SDK's beta tool runner with `stream: true` and `runToolsEagerly: true`, catch the call at its `content_block_start` event, before it has started, and hold it until the loop body ends.

```ts
// runner: from anthropic.beta.messages.toolRunner() with those two options
// confirm: your own approval function
for await (const messageStream of runner) {
  for await (const event of messageStream) {
    if (
      event.type === 'content_block_start' &&
      event.content_block.type === 'tool_use' &&
      event.content_block.name === 'delete_file'
    ) {
      runner.deferToolCall(event.content_block);
    }
  }

  const pending = runner.deferredToolCalls;
  if (pending.length > 0 && !(await confirm(pending))) break;
}
```

Breaking there prevents the held call from ever running. The holding method is `deferToolCall()`, and its list, `deferredToolCalls`, does not wait, so check it only once the stream is over.